**Annotated request: where `cache_control` can go in a Claude API call**

The fragment below shows a system prompt split into two text blocks. Each carries a breakpoint, meaning a `cache_control` marker that tells Claude prompt caching to store the prompt up to and including that block.

```json
"system": [
  {"type": "text", "text": "<company style guide>",
   "cache_control": {"type": "ephemeral", "ttl": "1h"}},
  {"type": "text", "text": "<project brief>",
   "cache_control": {"type": "ephemeral"}}
]
```

1. **The first marker has a `ttl`.** Setting `"ttl": "1h"` gives the entry a one-hour lifetime.
2. **The second marker has none.** With only `"type": "ephemeral"`, the entry gets the default TTL of 5 minutes.
3. **The two lifetimes are priced differently.** A 5-minute write is billed at 1.25× base input price and a 1-hour write at 2×. The hour is useful when traffic comes in bursts with pauses between them, and because the write costs double the base price it takes more reads to pay for itself.
4. **Two slots remain.** A request holds at most 4 breakpoints.
5. **System text is only one possible host.** Tool definitions accept the marker, and so do message content blocks of type `text`, `image`, `tool_use`, `tool_result` and `document`.

None of this hand placement is required when a single breakpoint at the end is enough. A top-level `cache_control` on `messages.create()` puts the marker on the last cacheable block automatically, as in this Python SDK call:

```python
client.messages.create(
    model=MODEL,
    max_tokens=MAX_TOKENS,
    system=system_blocks,
    messages=messages,
    cache_control={"type": "ephemeral"},
)
```

Use the top-level form when fine-grained placement doesn't matter, and per-block markers when the cached portion has to end at a specific place.